Once a week, a patent-search firm has Claude Opus 5.6 compare several thousand new filings against one long, unchanging set of classification guidelines. Nobody reads the results until Monday. The developer assumes that the Claude API lets her pick only one way to save, either on the repeated guidelines or on the lack of urgency.

She can have both. Prompt caching, which reduces the cost of repeated context, suits the guidelines. The Batch API, meant for tasks that are not time-sensitive, suits the weekly run. The two discounts can be combined, and using the features together saves significantly compared with standard API calls. Cache read prices differ by model; on Claude Opus 5.6, cache hits cost $0.20 per million tokens against a $4 base input price. One exception matters: Claude Managed Agents sessions have no batch mode, so the Batch API discount does not apply to them.